Kwame is a freelance developer with twenty skills installed, and he wants to know what each one costs him before he has typed a single request. Agent Skills load in stages, an approach called progressive disclosure, and only the first stage happens up front. At startup the agent loads the metadata of all skills, which means the `name` and `description` fields from each `SKILL.md` frontmatter, at about 100 tokens per skill. For a PDF skill, that is these two fields:

```yaml
name: pdf-processing
description: Extract PDF text, fill forms, merge files. Use when handling PDFs.
```

This applies to every skill, whether or not the session ends up using it. The instructions in the body wait until the skill is activated, and bundled files wait until they are required.